Two rules, such as running `make lint` before committing and never pushing directly to main, can reach Claude Code as organization-managed memory through one JSON string in `managed-settings.json`. Markdown headings and list markers stay as they would appear in a CLAUDE.md file, while line breaks become `\n`:

```json
{
  "claudeMd": "# Engineering rules\n\n- Always run make lint before committing.\n- Never push directly to main."
}
```

The key holding that string is `claudeMd`, and it works only in managed settings.